# Test Plan: Edge Cases for a Workflow Run Client

This plan targets a Python client for Claude Managed Agents sessions (beta, header `managed-agents-2026-04-01`) whose agent starts workflow runs. A run executes an agent-written program in the background, with its agents in session threads. Each case feeds events to the client's loop and checks the reaction.

**T1. Late tool result.** Make this call raise `anthropic.BadRequestError`:

```python
client.beta.sessions.events.send(session_id, events=[{
    "type": "user.custom_tool_result",
    "custom_tool_use_id": event.id,
    "content": [{"type": "text", "text": result}],
}])
```

Pass: the client catches the error and continues reading. The API can refuse a result sent too late.

**T2. Call closes during approval.** Hold an approval open, then close the call, as an interrupt or the server's archiving of the thread can. A client that handles calls serially leaves the other calls waiting and still runs the tool after approval. Pass: the observed behavior is recorded and matches what the team intends.

**T3. Idle after an interrupt.** Deliver `session.status_idle` following the client's own `user.interrupt`. Pass: the client ignores it when judging completion, and counts only an idle that follows its next `user.message` or `user.define_outcome`.

**T4. Confirmation for built-in and MCP tools.** Deliver `agent.tool_use` and `agent.mcp_tool_use` with `evaluated_permission` set to `ask`. Pass: both get an answer, and at least one path denies. Blanket approval fails the test, since it turns `always_ask` into `always_allow` in practice.

**T5. `retries_exhausted`, server resumes.** End a run with its result unread, then send this idle, which marks a failed agent turn. The server starts a fresh turn unprompted in this situation. Pass: the client sees `running` and waits for the following idle.

**T6. `retries_exhausted`, session stays idle.** Pass: the client surfaces the earlier `session.error`. After the cause is fixed, it sends a `user.message` or reads each run's `result`.